**I signed in to Claude Code with my Claude Console account. Am I right that this is billed by tokens rather than as part of a subscription?**

Yes. When Claude Code is used with a Claude Console account, it consumes API tokens, and those tokens are charged at standard API pricing. The Console account is one of several ways to access Claude Code. The others are a Claude Pro, Max, or Ultra plan and a Team or Enterprise plan, and with those you sign in using Claude credentials instead of Console credentials.